Under the rules of the Claude Code Migration Kit from Anthropic, upstream defects are copied faithfully, tagged BUG(port), and fixed only once parity is reached. Run 2 (C → Rust, 2026-06-11) showed that the kit had no process for those markers after parity, and also that nothing defined when Step 6 counted as done. The maintainers closed the second gap by defining a done-gate for Step 6 and the first by adding a prompt file, `prompts/06-post-parity.md`.